The **Send file content** switch adds the whole file to the file frames that Inference hooks (Claude Enterprise, file checks in beta) send your AI security server, wherever the upload route can send it. That whole file may include parts the app doesn't display. The switch starts off and can be turned on only while **Check files** is on. Enable it solely when the server needs the bytes, and make sure the server accepts request bodies up to 64 MiB, or else reduce **Largest file size (MB)** until file frames fit.